A finance manager at a mid-sized design agency is preparing a quarterly review and wants to know how many tokens each person in the company's organization consumed between two dates. A single total for the whole team would not answer her question, since she needs the figures broken out person by person.

The Claude API has a beta organization analytics endpoint for this, documented as the User Usage Report under the operation name "Get Per-User Token Usage". It returns per-user token usage across a date range. Her developer calls it with the HTTP GET method on this path:

```
GET /v1/organizations/analytics/user_usage_report
```

One label matters before anyone builds the review process around it: Anthropic's documentation marks this endpoint as [Legacy], describing it as "[Legacy] Get per-user token usage across a date range."